**Gate 6 and the improvement hold in oncall-kit**

Gate 6 is the posting condition cited when the mood, the weather routine's health label, gets worse in the fictional weather-week example of Anthropic's anthropics/oncall-kit. Worsening is posted at once: on Tuesday at 14:10 the trigger reads "now overcast (was sunny)". Improvement is handled differently and must wait for a second cycle to confirm it:

```
Tue 15:30  full cycle · mood computed partly_cloudy · HELD (improvement
           needs a confirming cycle) · skip
Tue 15:50  full cycle · hold confirmed · POSTED · trigger:
           "now partly_cloudy (was overcast)"
```